**`interactive_message_actions` in zoom-erp-chatbot-sample**

`interactive_message_actions` is the event under which zoom-erp-chatbot-sample, Zoom's Team Chat ERP sample, handles a click on an approval button. The handler takes the clicked button's value from `payload.actionItem.value` and splits it at the underscore into a decision and an expense ID. It then updates the ERP status and sends a confirmation to `payload.toJid`. The Zoom plugin's Team Chat samples reference shows the handler:

```javascript
case 'interactive_message_actions': {
  const action = payload.actionItem.value;
  const [decision, expenseId] = action.split('_');
  
  await updateERPStatus(expenseId, decision);
  await sendConfirmation(payload.toJid, decision);
}
```